**Q: My understanding is that the decision rules for Anthropic's prior auth skill come from a rubric file, not from fixed logic. Is that so?**

Yes. The Prior Authorization Review skill in the anthropics/healthcare repository keeps its configurable decision logic in a file named rubric.md. The Intake & Assessment subskill labels decision policy enforcement "CRITICAL" and tells Claude to read rubric.md first, to understand the current policy before making any decision. Claude is then to apply the decision rules that the file specifies and follow its evaluation order. Two prohibitions go with this: no decisions without first reading rubric.md, and no outdated or hardcoded decision logic. The resulting recommendation is a draft, which requires review by appropriate professionals before it becomes final.